**Troubleshooting: a 400 error after copying a schema from an OpenAPI spec (PHP SDK)**

*Symptom.* A PHP service calls the Claude API with structured outputs, the feature that makes Claude's response follow a JSON schema sent with the request. The schema was lifted from an OpenAPI spec, and the request returns a 400 error.

*Likely cause.* An OpenAPI spec can contain JSON Schema features that structured outputs do not support, and unsupported features return a 400 error. The schema rules for structured outputs define which features are supported. The same rules also address property order, complexity limits and schema compilation.

*Fix.*

1. Delete every unsupported feature from the schema.
2. Remove keywords that are not part of JSON Schema, such as OpenAPI's `nullable`.
3. Give every object `additionalProperties` set to `false`.
4. Pass the cleaned associative array to `JSONOutputFormat::with()` inside `OutputConfig::with()`.

```php
use Anthropic\Messages\OutputConfig;
use Anthropic\Messages\JSONOutputFormat;

$client = new Client();

$message = $client->messages->create(
    maxTokens: 1024,
    messages: [
        ['role' => 'user', 'content' => 'Extract the contact: John Smith (john@example.com)'],
    ],
    model: 'claude-opus-5-6',
    outputConfig: OutputConfig::with(format: JSONOutputFormat::with(schema: [
        'type' => 'object',
        'properties' => [
            'name' => ['type' => 'string'],
            'email' => ['type' => 'string'],
        ],
        'required' => ['name', 'email'],
        'additionalProperties' => false,
    ])),
);
```

The text block of the response holds the JSON, which `json_decode()` turns into PHP data.

*Related option.* Sending plain JSON suits a schema that comes from a file, an OpenAPI spec or runtime code. The Claude SDKs also ship structured outputs helpers that transform schemas, and PHP is one of three languages, with Java and Ruby, that have helper options.